**Q: When I fetch a Claude model's info, where do I see support for things like clearing old tool uses, compaction, or web search?**

They are nested entries under `capabilities` in the response of the Claude API's beta Get a Model endpoint, `GET /v1/models/{model_id}`. The example response groups them in three objects, and every entry has a `supported` flag:

- `capabilities.context_management` lists `clear_thinking_20251015`, `clear_tool_uses_20250919` and `compact_20260112`.
- `capabilities.compaction` lists `summarize`.
- `capabilities.server_tools` lists `code_execution` and `web_search`.

Web search is therefore at `capabilities.server_tools.web_search.supported`, and tool-use clearing at `capabilities.context_management.clear_tool_uses_20250919.supported`. Note that `compact_20260112` belongs to `context_management`, while `summarize` belongs to the separate `compaction` object.